**Dropping an unfinished Claude turn and beginning it fresh**

Sometimes the partial output of a turn is abandoned. Two things need cleaning up in that case. The new request omits both the resumption token and every block that the unfinished turn produced, and the application clears from the screen whatever that turn had shown. Claude Platform's Resumable Messages beta names this option Start again, one of three ways forward when no usable token is available.